Wherever message threads are available, the tool runner in the Claude SDKs uses one unless you choose otherwise. The runner is the beta helper that executes Claude's tool calls and handles the request/response cycle. This default affects one rare situation: when Claude's output doesn't match the schema you supplied, some streams on a message thread end with an API error. The thread isn't mandatory, and the tool runner can also be run without one.